`SdkPluginConfig` dicts, the plugin configuration type of the Python Agent SDK, are collected in a list with one dict per plugin. Every entry sets `type` to `"local"`, the only supported value at present, and sets `path` to the plugin directory. In this example the first entry uses a relative path and the second uses an absolute one:

```python
plugins = [
    {"type": "local", "path": "./my-plugin"},
    {"type": "local", "path": "/absolute/path/to/plugin"},
]
```